Before building an agent, an enterprise has to decide whether the work is agent-shaped (suited to an agent), whether building it is worthwhile, and whether the organization is ready. After that, it studies how the work is currently done and designs three things: the architecture of the agent, the platform for it, and the acceptance criteria. Anthropic's forward deployed engineering playbook calls the first set of decisions Phase 1, Prioritize the use case, and the second set Phase 2, Discover and design.